**Correlating Claude Code OpenTelemetry logs, and truncated content**

*We export Claude Code telemetry over OpenTelemetry. Two problems: tying log events to individual messages and tool origins, and long content getting cut off. Anything for either?*

Claude Code 2.1.214 (July 18, 2026) addressed both. It added three attributes to OpenTelemetry log events: `message.uuid`, `client_request_id`, and `tool_source`. They were added for message-level correlation and for tool provenance, that is, knowing where a tool came from.

The cut-off you're seeing is the truncation limit on OpenTelemetry content attributes, which is 60 KB. The same release added `CLAUDE_CODE_OTEL_CONTENT_MAX_LENGTH` to configure that limit. If the attributes are missing from your events, run `claude --version` and check that the installation is at 2.1.214 or later.